For a weekly engineering report, the owner of a car-rental booking bot on Claude Haiku 5.5 wants to group broken conversations by cause, using names that line up with what the Claude API itself says. He has been inventing his own labels in a spreadsheet.

`prefix_diff.py` already supplies them. The script compares consecutive captured requests for edits that invalidate preserved thinking, the check tying each `thinking` block to the conversation before it. Every `MISMATCH` comes with a verdict in the API's vocabulary, made of four fields:

```text
kind=system_changed; pattern=system_rerendered; sections=system; changed_validated=system.0
```

He can group by `kind`, `pattern`, `sections` and `changed_validated`. One caution belongs in the report: `pattern` is the script's guess, phrased in the API's words. When the API's own header for that request gives a different answer, the header is the authority and its value is the one to record.